**I thought Agent Skills only worked against Anthropic's own Claude API. We're looking at AWS or Google Cloud, so do we lose them?**

No, Agent Skills reach beyond the first-party API. They are stable on the Claude API, on Claude Platform on AWS, and on Claude Models on Google Cloud (Anthropic managed). Match those offering names exactly when you evaluate, since they are the AWS and Google Cloud offerings with listed support.

A fourth platform, Microsoft Foundry (hosted on Anthropic), is also stable but has conditions. It covers deployments hosted on Anthropic only, and the skill version download endpoint, `GET /v1/skills/{skill_id}/versions/{version}/content`, is not supported there.